A developer in the anthropics/anthropic-sdk-typescript repository who wants only some of the ecosystem test projects (small projects that exercise the packed SDK) passes a name or a glob. Someone who already has `.pack/anthropic-ai-sdk.tgz` can avoid building and packing again, and an overview of projects and known failures is one flag away:

```sh
pnpm test:ecosystem node-ts-esm 'browser-*'  # by name or glob
pnpm test:ecosystem --skip-build --skip-pack # reuse the tarball
pnpm test:ecosystem --list                   # projects and known failures
```

All three are forms of `pnpm test:ecosystem`, whose bare form does the build, the pack and a run of every project.